While troubleshooting an `invalid_grant` refresh failure in Sign in with Claude (beta), it helps to look beyond whether the user unlinked the app. A different action on claude.ai can lead to the same result: the user may have clicked **Log out of all devices**. The fix is a fresh sign-in with offline access, the approval that lets the app keep its access. If the app keeps tokens on each device, the user should be the one to start that sign-in, because it ends their tokens on other devices.